The iOS Simulator pane belongs to the Code tab of Claude Desktop, and it opens automatically. In this pane you can watch Claude run and test your iOS app. The Claude Code CLI handles the iOS simulator another way: it drives the simulator via computer use, the feature that is enabled in the CLI through `/mcp` on macOS.